**Picking an effort level with the arrow keys**

Adjusting how Claude Code trades speed against intelligence became a keyboard-driven choice on April 16, 2026. Version 2.1.111 introduced a slider on which a user stepped through the effort levels with arrow keys and then locked in a selection by pressing Enter. The slider appeared when the user typed the `/effort` command on its own, without supplying any argument after it.